**A personal sorting routine before standalone Claude Design closes**

Standalone Claude Design (claude.ai/design) closes on December 14, 2026. Your originals remain there until that day, and anything left is deleted some time later, per Anthropic's data retention practices. Sort your projects into these groups first.

**Projects you own.** Move the ones you want to keep to Claude, or save their files: click "Download" on the home page, then "Download everything." Chats and comments aren't included. If your organization has the HIPAA-ready configuration, download each project individually instead. An ended individual plan doesn't block you from moving, downloading, or deleting your own projects.

**Projects you rely on whose owner is away.** The original can't be reassigned, and only its owner can move it on its own. If you can open it, choose "Duplicate project" from the menu next to its name and move your copy, then share that copy again in Claude. Duplicate before the original moves, because the option is gone afterward.

**Projects that are read-only.** These have most likely moved already. Click "Open in Claude" in the banner. When the message is "This artifact is private," use "Request access," or ask an admin if no such button appears. When the banner names a person, ask them to share the artifact. Without a banner, you may have only view access or an ended individual plan.

**Moved copies you'd like to clear out.** An owner can delete the read-only copy and the artifact in Claude stays intact. The deletion is permanent, removes everyone's chats and comments plus any files that didn't move, and rules out moving the project to Claude again.